**Q: I told Claude for Manufacturing "set us up, use what you have" at the start. That counts as my approval to save the profile, doesn't it?**

A: No. The plugin's `onboarding` skill has a rule called "two turns, never one." The turn that first displays the full Plant context draft, which is your plant's configuration profile, has to stop there with a plain request for a yes. Writing the block, and rendering or publishing the config page, can happen only in a later turn, after you give an explicit yes with the draft on screen. "Set us up," "carry on" and "use what you have" started the work, but nobody had seen the draft when those words were said, so they do not approve it.